The automated build and deploy jobs at a game studio have grown to dozens of files, and the platform engineer who inherited them cannot tell which ones break the studio's own security rules. The jobs are GitHub Actions workflows, and the rules are already written in the studio's CLAUDE.md files, which Claude Code can reference. According to Anthropic's guide "Scaling agentic coding across your organization," a team can configure a `/security-review` slash command in Claude Code that audits GitHub Actions workflows for security vulnerabilities by checking them against policies defined in its CLAUDE.md files. The guide presents this as something a team configures, in addition to using `/security-review` for ad-hoc analyses from the terminal before committing code. For the engineer, the steps are to define the policies in CLAUDE.md and then configure the command to check the workflows against them.